The IT lead at a fabrication company is asked what must be hooked up before the estimators can price jobs with Claude. For the quote-build skill in the Claude for Manufacturing plugin, no connector is required. It can run on the intake form and pasted cost figures alone.

Where systems are connected, the skill reads more. From NetSuite or Infor M3, or any ERP mapped into the plant's dataset, it takes standard cost, actual cost on closed work orders and purchase prices; Infor M3 gives no standard cost, so last purchase price comes first there. Microsoft 365 supplies prior quotes and templates. A planning export shows shop load, and Autodesk Fusion provides CAM-derived hours. The finished quote uses the plant's own template. She can therefore let the estimators start with pasted cost figures and add connections later.